**Q: We have Microsoft 365 set up in Claude for Government, so Claude should already have the SharePoint list and sharing link tools, right?**

Not by default. Claude for Government release 2026.12.09.1 added **SharePoint lists and page publishing** and **Sharing links** to the **Microsoft 365** card under **Config > Integrations**, and both were off by default. Open that card and turn on the ones you want members to have. Also check which app version members run, because Claude Desktop 18.57950 and earlier versions don't have these tools, whatever the card is set to.